`source_type` is a read-only String attribute of the `anthropic_beta_rbac_group` data source in the Anthropic Terraform provider, which is in public beta. It tells how the RBAC (role-based access control) Group was created and has two available values:

```
"direct"
"scim"
```

The value `"direct"` marks groups created directly, for example in the organization's admin settings. The value `"scim"` marks groups provisioned by the identity provider.